Measuring a Claude API request before sending it does not require a separate input format. The structured inputs prepared for creating a message, including a system prompt, tool definitions, images and PDFs, can go to the token counting endpoint, `messages/count_tokens`, subject to a few exceptions such as the MCP connector. What comes back is one total for the input, reported under the name `input_tokens`.